**Briefing: the layout of the company research document in initiating-coverage**

In Anthropic's financial-services repository, the initiating-coverage skill of the equity-research plugin ends the workflow of Task 1 (Company Research) with Step 7, Synthesis and Writing. That step gives the document nine sections, each with a word target.

| Section | Words |
|---|---|
| Company Overview | 800-1,200 |
| Company History | 800-1,200 |
| Management Team | 1,000-1,400 |
| Products & Services | 700-1,000 |
| Customers & Go-to-Market | 500-700 |
| Industry Overview | 800-1,200 |
| Competitive Landscape | 700-1,000 |
| Market Opportunity | 500-700 |
| Risk Assessment | 600-900 |

The Company Overview says in plain English what the company does, then how it makes money, where it operates, and how large it is by revenue, employees and customers. Company History tells the founding story, gives a timeline of major milestones, and covers strategic pivots, key acquisitions and developments of the last 1-2 years.

Management Team has the largest target. It holds a 300-400 word bio for each of 3-4 key executives, together with board composition and governance, insider ownership, and an assessment of management's track record.

Market Opportunity presents the sizing and methodology for the total addressable market (TAM), market growth projections, the company's serviceable market, the market share opportunity and the penetration strategy.

After the ninth section comes a Data Sources section. It lists all sources used, includes dates and URLs, and is organized by source type.